When a Claude Enterprise admin only wants spend totals or a CSV download and would rather not program, the beta project tag reports of the Usage and Cost Analytics API aren't the best fit. The choice is the claude.ai page called "spend by project or tag" (claude.ai/admin-settings/usage/projects), which is limited to its own available periods and counts chat and session tags in its totals. When the goal is capping what each member can spend, turn to the Spend Limits API.